After a refactor, a language-school scheduling agent can no longer book rooms. The booking client puts its key in the request payload. The provisioning script used to say nothing about placement, and someone added `{"header": true}` thinking it merely spelled out a default.

That edit changed the outcome. When you create an `environment_variable` credential in a Claude Managed Agents vault (beta), the optional `injection_location` object chooses where the placeholder is swapped for the secret. Leaving the whole object out enables headers and body together. Once the object is present, each field missing from it becomes `false`, so `{"header": true}` yields a header-only credential.

For this client, the script should either drop the object again or name the body explicitly:

```json
{"injection_location": {"header": true, "body": true}}
```

These defaults apply on create only; updates merge field by field. Self-hosted sandboxes don't yet support environment variable credentials.